The pre-built skills in the ZoomInfo plugin for Claude chain ZoomInfo tools into finished go-to-market (GTM) jobs. Those jobs include researching an account, mapping the buying committee, sizing the TAM (total addressable market), scoring accounts and leads, preparing for a meeting, and analyzing a competitor or a tech stack. The plugin's listing adds that there are "many more."